**Triggering a plugin skill on demand**

*Agent SDK, plugin loaded. How do I force a specific skill to run?*

Send the skill's namespaced slash command as the prompt, in the form `/plugin-name:skill-name`. For a skill called `greet` in a plugin called `my-plugin`, the prompt you pass to `query()` in the Claude Agent SDK is `/my-plugin:greet`. This works the same way in the TypeScript and Python SDKs.

Direct invocation is one of two routes. Skills are capabilities that Claude can also invoke autonomously when they are relevant, so a skill stored in the plugin's `skills/` directory may run without any slash command. Use the explicit `/plugin-name:skill-name` prompt when you want that particular skill to run. If it doesn't work, check that you included the plugin name as the prefix.